Farah runs operations for a small design studio and is building a Claude Code plugin that connects to the team's task tracker. The connection is set up, and she wants to know how to refer to its individual actions from inside her plugin.

The tool-usage reference of the mcp-integration skill, part of the plugin-dev toolkit in the anthropics/claude-plugins-official repository, answers this. Once an MCP (Model Context Protocol) server is configured, its tools become available under this name format:

```
mcp__plugin_<plugin-name>_<server-name>__<tool-name>
```

She fills in the name of her plugin, the name of its server and the name of the tool. According to the reference, a plugin's commands and agents use these tools just like built-in Claude Code tools. For a plugin named `asana` with a server named `asana`, the task search tool is `mcp__plugin_asana_asana__asana_search_tasks`.